**Reading the pixel limit after an oversized image error**

An image sent to the Claude Messages API can be wider or taller than its request allows. The error details then state the ceiling that was broken: the greatest width or height, counted in pixels, permitted for an image on that particular request. The figure appears in `max_side_length_pixels`, next to the code shown below, and the object holding both is `ImageDimensionsTooLargeErrorDetails`.

```json
{ "error_code": "image_dimensions_too_large" }
```